The engineers at Kwame's game studio complain that Claude Code, Anthropic's agentic coding tool, asks before reading documentation sites he has already approved. Kwame, who administers the tool, wants to keep the rule that makes Claude ask about every other site. He also wants to be the one who decides which commands are left out of the sandbox.

Claude Code 2.1.345 added two managed settings that fit these goals:

- `permissions.webFetchAllowRulesSkipAsk`: Claude then fetches the sites that are allowed without asking, even if a rule makes it ask about all others.
- `sandbox.allowManagedExcludedCommandsOnly`: with it, only admins can exclude commands from the sandbox.

Kwame puts both in managed settings. The first removes the prompts for his approved sites while the ask rule still covers the rest, and the second leaves sandbox exclusions to admins alone.